A developer inherits an old MCP client and finds it uses something absent from today's specification. She wants to learn when it was taken out and what was supposed to replace it.

The deprecated registry, `deprecated.mdx`, defined by SEP-2596 (created 2026-04-17, Final), is the place to look for features retired under this Model Context Protocol policy. Deprecating a feature adds a row recording its deprecation SEP, the revision, the migration path, and the earliest removal. Removing the feature does not erase that row. The row moves to a Removed section on the same page and gains a link to the changelog entry for the removal, which makes the page a historical record as well as a list of what is currently Deprecated.

Following that link leads her to the last Final revision that had the feature. The current specification holds the authoritative requirements.